Renske is moving a language practice app from Anthropic's Claude API to Claude on Amazon Bedrock. In the old code, when a learner advanced a level, the app dropped new instructions into the middle of the conversation history. She needs to know whether that carries over.

It doesn't. The old code used mid-conversation system messages, which some Claude models support on the Claude API: a message with the `system` role is added to the `messages` array instead of changing the top-level field. That feature isn't available on Amazon Bedrock. There, system instructions are set through the top-level `system` parameter on each `converse` call, as in this Python example:

```python
response = client.converse(
    modelId=model_id,
    messages=messages,
    system=[{"text": system_prompt}]
)
```

When a learner advances, Renske sends a different `system_prompt` on the next request, since the value can change between requests.